To check time entries, invoices and trust balances, read what clients have exchanged with the firm in the client portal, or go through leads, an attorney or staff member at a firm using MyCase can put the question to Claude in plain language. These review requests run through the 8am MyCase plugin, which connects Claude to MyCase, the legal practice management software from 8am, under the user's own MyCase permissions.